**Q: My Claude Code plugin ships some files in `bin/`. I assumed validation would only warn about that and never fail, even in strict mode. True?**

Not in strict mode. Claude Code 2.1.336 added a `claude plugin validate` warning for a plugin with files in its `bin/` folder, because claude.ai refuses such a plugin. With the `--strict` flag, validation now fails on that plugin:

```bash
claude plugin validate --strict
```

Without `--strict` you get the warning. Either way, the check points to the same underlying problem: a plugin with files in `bin/` is one that claude.ai refuses.